A bioinformatics developer keeps receiving scientific documents in awkward formats, and the values inside need reshaping before they are of any use. She wants to know whether anyone has seen a language model cope with material this messy.

Ashu Singhal, co-founder of Benchling, described such a test in Anthropic's case study on his company, which makes an R&D platform for biotech. "When we tested various models on complex scientific documents, Claude 3.7 Sonnet could understand and extract data from complicated file formats. It handled complex transformations that other models simply couldn't," he said. His account covers two abilities: pulling data out of difficult files and transforming it. It is Singhal's report of Benchling's own comparison, made while the company was choosing a model, and Benchling went on to adopt Claude in Amazon Bedrock.